**`--session-id` when forking a Claude Code session**

The `--session-id` flag of Claude Code can set a custom ID for a forked session, a capability added in version 2.0.73. It works in combination with `--fork-session` and with one of two flags that pick up an earlier session, `--resume` or `--continue`. With `<id>` standing for the chosen ID, one such combination is:

```bash
claude --continue --fork-session --session-id <id>
```